To help a client understand whether an MCP tool changes anything, may be destructive, has no additional effect on repeated calls, or interacts with external entities, the server supplies four booleans. Two default to true (`destructiveHint` and `openWorldHint`) and two default to false (`readOnlyHint` and `idempotentHint`). None of them guarantees security, so a client should never rest a security-critical decision on them alone. These values are called tool annotations, and Anthropic's mcp-builder skill, in the `anthropics/skills` repository, lists them in its MCP Server Best Practices reference.